The coordinator's `system` prompt is where delegation policy belongs in a Claude Managed Agents multiagent session (beta). The coordinator is the agent that hands work to subagents, and its prompt should cover four points: what to hand off and to whom, how many subagents to run at once, what to keep for itself, and what is too small to be worth delegating. A Python SDK argument for `client.beta.agents.create()`:

```python
system="Send changed paths to three Concurrency reviewers in parallel and the test command to Test writer. Keep design decisions for yourself. Do not delegate one-step lookups."
```